**We refuse AI training on everything, full stop. I believe the commercial-legal plugin lets you just say no across the board in setup. True?**

True, with one condition on how it gets written down. The cold-start-interview skill of the commercial-legal plugin, in Anthropic's claude-for-legal repository, accepts "Hard no across the board" as a valid answer, but describes it as "seven hard nos, written explicitly, not one." The interview covers seven dimensions of AI/ML training rights, and the skill records a position per dimension in the practice profile, the file that holds your team's configuration. The positions go under this heading:

```
## AI/ML training rights
```

A blanket refusal therefore appears there as seven explicit entries.